An analytics engineer suspects that a new join counts some orders twice, and the same change has left copied functions scattered through the code. She wants focused reviews that end in clear verdicts.

The Abo Fles plugin in the Claude marketplace has reviewers on its Verify side, each returning PASS or FAIL with evidence. `abofles-data` (tag Data) checks pipelines, metrics, joins, double counting, backfills, freshness and data contracts, which covers her order problem. `abofles-cleancoder` (tag Clean) checks naming, duplication, dead code, function size and module boundaries, with no behaviour changes, which covers the copied functions. Another Verify reviewer, `abofles-compliance` (tag Compliance), checks PII exposure, consent, retention and deletion, audit trail and regulatory text. For this change, the Data and Clean reviewers are the two that match her concerns.